# Configuration memo: constants for a Managed Agents client

A client library for Claude Managed Agents needs three sets of exact strings. Keeping them together makes typos easy to spot.

**The beta header.** Managed Agents is a beta feature whose beta header is `managed-agents-2026-04-01`. The beta status holds on all four platforms that offer it: the Claude API, Amazon Bedrock, Claude Platform on AWS, and Claude Models on Google Cloud (Anthropic managed).

**The model allowlist.** This Python set holds every model that Managed Agents supports. Two IDs end in a date, `claude-haiku-4-5-20251001` and `claude-opus-4-5-20251101`.

```python
SUPPORTED_MODELS = {
    "claude-fable-5-2", "claude-fable-5-1", "claude-fable-5",
    "claude-mythos-5-2", "claude-mythos-5-1", "claude-mythos-5",
    "claude-mythos-preview",
    "claude-opus-5-6", "claude-opus-5-5", "claude-opus-5",
    "claude-opus-4-8", "claude-opus-4-7", "claude-opus-4-6",
    "claude-opus-4-5-20251101",
    "claude-sonnet-5-6", "claude-sonnet-5-5", "claude-sonnet-5",
    "claude-sonnet-4-6",
    "claude-haiku-5-5", "claude-haiku-4-5-20251001",
}
```

**Event names, in two lists.** Persisted event types are written as `{domain}.{action}`. In `user.message` the domain is `user` and the action is `message`, and `session.status_idle` splits the same way. Event deltas, which exist only on the stream, are the exception to that convention, so a validator that enforces the pattern should apply it to persisted events alone.

Webhook event types have a list of their own, and some names differ from those on the session stream. The idle status shows the trap:

```python
STREAM_IDLE = "session.status_idle"
WEBHOOK_IDLE = "session.status_idled"
```

A webhook handler that compares against `STREAM_IDLE` never matches, because the webhook's name ends in an extra `d`.